A climate-news site has Claude plot temperature charts and stitch short animated clips by running code. An editor is curious whether those files come with any marking, and the developer is considering writing a post-processing step to stamp each one after download.

The Claude API already marks them under specific conditions. The September 1, 2026 release notes announced C2PA Content Credentials on supported image, video, and audio files that Claude produces through the code execution tool. The credentials are present when the files are retrieved through the Files API on the Claude API.

Developers need not change their requests or response handling. The site keeps generating charts and clips with the code execution tool and keeps downloading them with the Files API. The announcement covered supported files of those three kinds, so the developer shouldn't assume it extends to every output.